**Three entries in a continuation's `messages`**

`messages` carries the entire conversation when you continue a paused programmatic tool calling turn on the Claude API (code execution version `code_execution_20260120` or later). After a first pause it holds the original user request, the paused assistant turn, and a user message with the result. The assistant entry repeats its `text`, `server_tool_use` and `tool_use` blocks, with `caller` intact.

```python
# Python SDK
messages = [
    {"role": "user", "content": "Query customer purchase history from the last quarter and identify our top 5 customers by revenue"},
    {"role": "assistant", "content": [
        {"type": "text", "text": "I'll query the purchase history and analyze the results."},
        {"type": "server_tool_use", "id": "srvtoolu_abc123", "name": "code_execution", "input": {"code": "..."}},
        {"type": "tool_use", "id": "toolu_def456", "name": "query_database", "input": {"sql": "<sql>"},
         "caller": {"type": "code_execution_20260120", "tool_id": "srvtoolu_abc123"}},
    ]},
    {"role": "user", "content": [{"type": "tool_result", "tool_use_id": "toolu_def456", "content": "..."}]},
]
```